`static_bearer` and `environment_variable` vault credentials in Claude Managed Agents (beta) get 403 when code in a `limited` cloud sandbox creates one or updates its `auth` (`Auth` in C# and Go). The same code applies to creating or updating a vault, and to edits that touch only a credential's `metadata` (`Metadata` in C# and Go) or `display_name` (`displayName` in Java and PHP, `DisplayName` in C# and Go). For another organization's key the error arrives in stages from December 14, 2026. For the session's organization's key it starts at a later date.